When an agent built on Claude Platform makes fewer and shorter tool calls after a settings change, a lowered effort level is one explanation. Tool calls and function arguments are output tokens, just like response text and any active thinking, and one control shapes spending on all of them. That control is the effort parameter, which has an effect even on requests where no thinking takes place.